**Questions and answers: storage that receives uploads from Claude**

These answers are for developers whose MCP connector is added from Claude's Connectors Directory and uses the experimental extension `io.modelcontextprotocol/files`, which is expected to have breaking changes. An upload target is the URL and headers that the server returns for each file.

*Who sends the bytes, and how often?* Anthropic's servers send each file to its target at most once, after the MCP server returns its upload request.

*What does the request look like?* It always has a `Content-Length` and the headers that the target listed. Without a `form` field, the body is the file, and there is a `Content-Type` only if one was listed. With `form`, the request is `multipart/form-data`.

*My storage accepts only multipart. What do I set?* Use the extension's `form` field, set `method` to `"POST"`, and leave the `Content-Type` header off. Authorization and the staging place can go in the form's fields instead of the URL.

*How should the target reply?* It replies with a `2xx` status, uncompressed, and only after the entire file is stored. Claude ignores the body. Any other status fails the upload, no second tool call follows, and the server should delete staged bytes after its `requestState` string expires.

*How do I sign URLs in Python with `boto3`?* Create the client with the bucket's region and `Config(signature_version="s3v4", s3={"addressing_style": "virtual"})`. In some regions the default signature covers neither `Content-Length` nor the write-once header. Avoid dots in the bucket name, which move the URL to a host shared by all customers.

*Why does my URL include `x-amz-checksum-crc32=AAAAAA%3D%3D`?* It names an empty body's checksum. Pass `requestChecksumCalculation: "WHEN_REQUIRED"` when creating the storage's JavaScript client.